**Q: I just shared business data with an AI tool that I shouldn't have. I figure there's nothing to be done now, so should I just be more careful next time?**

There are still steps to take, and speed matters. When something goes wrong with business data in an AI tool, Claude Academy's AI Fluency for Small Businesses course advises acting fast and doing two things: delete the conversation, and request data deletion. Do both, and don't stop after removing the chat.

For future tasks, the course recommends preparing data before you share it. Make a copy of the document, replace names with placeholders such as "Customer A," remove exact figures you don't need, and delete contact information entirely.